**Two credentials, two headers, and how far a test reaches**

An MCP call from a self-hosted Claude Managed Agents server can carry two kinds of proof. The agent token is a short-lived JWT that the server signs to name the agent. The vault credential is a stored secret. With a `secret_store` section in the settings file, the server writes each new vault credential's secret to your secret manager under your reserved `prefix`, and its database holds just a reference.

An MCP server entry with an `agent_token_header` field sends both. The vault credential travels in `Authorization`, and the token travels in `Agent-Identity-Token`.

The `check-gateway` command exercises only the token side, by sending a gateway valid and invalid tokens. One run covers one header, and without a flag that header is `Authorization`. For the other header, add `-agent-token-header`:

```bash
./cma-server check-gateway -config check-gateway.yaml -agent agent_011CYm1BLqPXpQRk5khsSXrs \
  -url https://mcp-gateway.example.com/tickets -agent-token-header
```

Here `check-gateway.yaml` is a separate settings file. It holds only the server's `mcp` and `agent_identity` sections, plus `limits.mcp_call_timeout` if the server sets it, with `key_file` pointing to the signing key on the machine that runs the command.

No vault credential is sent in any run, which leads to three cases:

1. The receiver lists tools on the token alone. The command can test it.
2. The receiver demands the vault credential before it lists tools. The command fails every time, so test this receiver in a session.
3. You want to know that the receiver turns away a vault credential that arrives without a token. Neither the command nor a session shows that, so ask the receiver's owner to confirm it.